Stopping something that runs in the background of your current Claude Code session starts from a list of those background items. The same list lets you check an item's progress or attach to it. An entry is not always still active, because finished subagents, the workers Claude delegates side tasks to, also appear there. The command that shows this list is `/tasks`.